**Our plan was to test each Claude API feature from our HIPAA-enabled organization. Anything not covered gets rejected with a 400, so whatever succeeds is safe for patient data, right?**

No. A request that succeeds is not proof that its features are covered by your Business Associate Agreement (BAA). The Claude API can return a 400 `invalid_request_error` naming features that aren't eligible under HIPAA readiness, but you shouldn't rely on that error to catch uncovered features. Establish coverage before any protected health information (PHI) goes out. Your signed BAA is the official source of truth, and you should check it together with the HIPAA Implementation Guide and Anthropic's feature eligibility table.